**Code review: a throttling check ported to Claude in Microsoft Foundry**

A pull request moves a Python service to Claude in Microsoft Foundry and keeps this helper, which receives the HTTP response headers of the last call:

```python
def should_pause(headers):
    remaining = headers.get("anthropic-ratelimit-tokens-remaining")
    return remaining is not None and int(remaining) < 1000
```

**Comment 1: the helper never returns `True` on Foundry.** Foundry leaves Anthropic's standard rate limit headers out of its responses, so `remaining` is always `None`. Swapping in a related header would not help, because all nine of these are absent:

- `anthropic-ratelimit-tokens-limit`, `anthropic-ratelimit-tokens-remaining`, `anthropic-ratelimit-tokens-reset`
- `anthropic-ratelimit-input-tokens-limit`, `anthropic-ratelimit-input-tokens-remaining`, `anthropic-ratelimit-input-tokens-reset`
- `anthropic-ratelimit-output-tokens-limit`, `anthropic-ratelimit-output-tokens-remaining`, `anthropic-ratelimit-output-tokens-reset`

Please remove the helper from the Foundry code path.

**Comment 2: handle the error itself.** When the service exceeds its rate limit, Foundry answers with `429 Too Many Requests`. The application should retry those requests with exponential backoff, lengthening the delay after each failed attempt. If the limit is too low for the workload, a rate limit increase can be requested through the Azure portal or Azure support.

**Comment 3: move visibility into Azure.** On Foundry, rate limiting is managed with Azure's monitoring tools in place of response headers. Azure Monitor tracks API usage, latency, and error rates, which covers the traffic view this service needs. Azure Log Analytics lets the team query and analyze request/response logs when failures need a closer look. Before the team asks for more capacity, Cost Management can monitor and forecast the costs associated with its Claude usage.